The Python SDK's `effective.list` call, under the beta path `client.beta.organization.spend_limits`, returns each Claude Enterprise member's effective monthly spend limit and period-to-date spend from the Spend Limits API. The example expects the Enterprise Admin API key in the `ANTHROPIC_API_KEY` environment variable. It keeps rows whose scope type is `user` and prints "unlimited" when `amount` is null.

```python
import anthropic

client = anthropic.Anthropic()

effective_limits = client.beta.organization.spend_limits.effective.list(limit=20)

for effective_limit in effective_limits:
    scope = effective_limit.scope
    if scope.type == "user":
        amount = effective_limit.amount or "unlimited"
        print(f"{scope.user_id}: {effective_limit.period_to_date_spend} of {amount}")
```